Instructions for Claude add up in Claude Tag: the text from every settings level that sets it is joined, starting with the broadest. One source object could not describe several contributors, so the Slack channel object in the beta Claude Tag API reports them as a list. That list is `sources.instructions`. It names the contributing levels in joining order, broadest first, and has no entries when none of them supplies text.